Monta is a plugin listed in the Claude marketplace, at claude.com/marketplace/plugins/monta. Its listing describes it as a way to "Operate EV charging infrastructure through the Monta API," where EV stands for electric vehicle. The plugin works by connecting Claude to Monta's hosted MCP server. Through that connection, Claude can work with Monta data such as sites, charge points and charges.